Nadia, a build engineer, runs her main Claude Code session in `dontAsk` mode. She asks it for two helper sessions, expects them to inherit that setting, and finds both of them in Manual mode.

Nothing is misconfigured. In Claude Code's agent teams, the main session is the lead and the helpers are teammates. A new teammate normally starts with the lead's permission mode, but `dontAsk` is an exception: when the lead is in `dontAsk` mode, the teammate starts in Manual mode instead.

Version matters for teammates shown in their own panes. For a split-pane teammate of a lead in Manual or `dontAsk` mode, starting in Manual mode requires Claude Code v2.1.317 or later, so Nadia confirms her version before relying on it there. Agent teams are experimental and stay disabled unless `CLAUDE_CODE_EXPERIMENTAL_AGENT_TEAMS=1` is set in `settings.json` or the environment.